**How Typefully describes itself on Claude's marketplace**

Typefully, in the words of its Claude marketplace listing, is "the social media scheduler top creators and brands use to write, schedule, and publish tweets, threads, and posts." The listing applies that description across six platforms: X (Twitter), LinkedIn, Substack, Threads, Bluesky, and Mastodon. The statement about top creators and brands is the listing's own characterization of who uses the product.